**Q: Name some actual prompt engineering techniques for Claude.**

Two examples are multishot prompting and structuring the prompt with XML tags. Both belong to prompt engineering, the collection of best practices for writing and improving prompts so that Claude grasps exactly what is being requested and how to respond. They are not the full list, since many other approaches exist alongside them.

These techniques are ways of writing a prompt, and applying one does not show whether it helped. To learn if adding XML tags or going multishot made your prompt better, use prompt evaluation, which is automated testing that can compare different versions of the same prompt.